**Q: What does each `mcp_servers` entry need in Claude Managed Agents, and can I skip `name`?**

You can't skip it. An entry in the agent's `mcp_servers` array, which lists the MCP (Model Context Protocol) servers to connect to, has three fields, and all are required:

- `type` is the string `"url"`.
- `name` is a unique name for the server. An `mcp_toolset` refers to the server by putting this value in `mcp_server_name`.
- `url` is the server's endpoint URL, which uses Streamable HTTP transport.

```json
{ "type": "url", "name": "linear", "url": "https://mcp.linear.app/mcp" }
```

The entry has no auth field. Credentials are stored in a vault that is attached to the session.